The REST retry rule in the Zoom plugin's guide "Automatic Skill Chaining: REST API + Webhooks" (anthropics/knowledge-work-plugins) sorts failed Zoom REST API calls by HTTP status. Responses with status `429` or any `5xx` status are retried with jitter, meaning a random variation in the wait between attempts. Business errors in the `4xx` range are treated differently: the guide says not to retry them blindly. Its exact wording is "retry with jitter for `429/5xx`; do not retry `4xx` business errors blindly."